Model access in Claude Enterprise can be restricted at two levels. At the organization level, each model is enabled or disabled for everyone, including Owners and Admins, and disabling one removes it from every picker org-wide. At the custom role level, each role grants members on Custom roles a subset of the org-enabled models. A role can't grant a model the org has disabled, because the org setting is always the ceiling. Claude in Chrome and Claude Security don't support these restrictions yet.